An engineer at an amateur sports-league scheduler runs Anthropic's check on a Google Cloud Storage bucket and is told that another organization has used it. She wants to know whether a permissions change will get her through.

The remedy is a different bucket. In customer-owned storage for Enterprise Frontier Safeguards (beta) on Claude Platform, a bucket that one Anthropic organization has put to use in a workspace is closed to every other organization. The report can come from **Test setup** in the Claude Console or from the Admin API's activate request.

She deletes the storage destination (Anthropic's record of the bucket, called an External Storage in the API), then repeats the create-and-test steps from the start with a new bucket name and a new empty folder. The bucket, key, and roles from her first Terraform apply stay where they are.